A service that collects Claude usage and cost data can limit credential exposure in two ways. It can hold a dedicated Admin API key, stored in a secrets manager and rotated regularly, with a key expiration chosen at creation to force rotation of a Console Admin API key. Alternatively, in a Console organization, it can call the beta Usage and Cost Analytics API with short-lived tokens, leaving no long-lived key to leak. Those tokens come from a Workload Identity Federation rule with the `org:admin` scope.